A CA (certificate authority) that gets revoked on an MCP tunnel in Claude Enterprise causes immediate request failures on every install still using it. The failures continue until an Owner adds the CA again or the engineer replaces it. Adding it again comes with a firm limit: never do so if the CA's key could be exposed.